**Four wrong inferences the prospect-intake skill rules out**

The prospect-intake skill in Anthropic's Claude for Financial Advisors plugin gathers a prospect's files from connected systems. Its instructions name several conclusions that Claude must not draw along the way.

**"The registry is empty, so nothing is connected."** `ListConnectors` is the call that reports installed connectors. The skill states that it can reply "No installed connectors found" in a session with several live connectors, and that in some clients it shows a card to the user and returns no data at all. An empty result is therefore read as unknown. In the skill's words, the call "explains a gap, it never establishes one".

**"The `connected` field tells the whole story."** The skill points Claude to `enabledInChat` instead. An entry with `connected: true` and `enabledInChat: false` is authenticated but turned off for the current chat, and the advisor should hear that they can enable it there. When `connected` is absent or `null`, the status is unknown, which is different from disconnected.

**"The name matches, so this is the prospect."** Claude is to show the advisor what turned up, meaning file names, email subjects and the CRM record, and confirm which items belong to the prospect before reading them. Where a CRM search yields more than one contact or opportunity, nothing is pulled from or attached to any of them until the advisor identifies the correct one.

**"Whatever was found can be used."** A prospect's files are confidential under the skill. Reading is limited to files confirmed as theirs, and the outputs receive only the information those outputs need.